The signer behind a fish farm's feed-log assistant is nearing its end date. The developer, who issued the server certificate in-house, expects the deployment to produce a successor on its own.

The tunnel stack doesn't renew a certificate authority (CA), and when you supplied the server certificate for a Claude Enterprise MCP tunnel, creating the replacement is your task. Do it in your own certificate system:

1. Create a self-signed root CA.
2. Dedicate it to the tunnel.
3. Make sure it meets all the tunnel's CA certificate requirements.
4. Save its certificate as `ca.crt` in a new directory.

That `ca.crt` is used later to check the renewed server certificate. Next, add the CA to the tunnel with an Owner. Finish the whole replacement before the old CA's expiry date, since requests fail once it expires.